Four rounds of changing `effort` left a wedding-planning assistant's score flat. The app's main Claude agent spawns helpers for venues, catering and scheduling, and the saved logs show only the main agent's messages.

Before concluding that the setting doesn't matter, check that it arrives. The `/claude-api hillclimb` workflow, a loop of editing a Claude app and rerunning a fixed eval, calls for two confirmations ahead of round 1 when a flow spawns subagents (those helpers). First, whatever is being iterated on, whether model, effort or prompt, must reach every subagent. Second, the traces must capture the subagents' turns as well as the parent's.

A knob that silently fails to propagate turns each round spent on it into a no-op. Here the developer should follow the `effort` value into each helper and extend the logging to record their turns.